**Which environment variables hold my Zoom credentials in the RTMS AI examples?**

The Zoom plugin's RTMS AI integration example, found in the anthropics/knowledge-work-plugins GitHub repository, uses two variables for Zoom RTMS credentials. `ZM_RTMS_CLIENT` holds the client ID and `ZM_RTMS_SECRET` holds the client secret:

```bash
# Zoom RTMS
ZM_RTMS_CLIENT=your_client_id
ZM_RTMS_SECRET=your_client_secret
```

Replace both placeholder values with your own client ID and client secret. The example groups these two under a "Zoom RTMS" heading, separate from the keys for outside AI services such as OpenAI or Deepgram, which have their own variables.